**Describing a tool's arguments to the Claude Messages API**

The shape of the arguments in a `tool_use` block's `input` is declared with a draft 2020-12 JSON Schema, placed in the `input_schema` field of a client tool definition (a tool executed by the caller). In the beta Claude Messages API, that definition sits in the `tools` array and also carries a `name`. Leaving out `description` is allowed, though including it is strongly recommended. This example requires a string `ticker`:

```json
[
  {
    "name": "get_stock_price",
    "description": "Get the current stock price for a given ticker symbol.",
    "input_schema": {
      "type": "object",
      "properties": {
        "ticker": {
          "type": "string",
          "description": "The stock ticker symbol, e.g. AAPL for Apple Inc."
        }
      },
      "required": ["ticker"]
    }
  }
]
```